Three pods serve a payroll software vendor's MCP tunnel in Claude Enterprise, installed with Helm. After adding an HTTP forward proxy's address, the developer wants proof of which path each pod takes to Anthropic, without digging through firewall logs.

The tunnel client's `doctor` command shows how the client connects. Timing matters: wait for the rollout to end and for this list to show no old pod.

```bash
kubectl -n mcp-tunnel get pods -l app.kubernetes.io/component=gateway
```

Then run `doctor` on every pod in the list, replacing `<pod>` with the pod's name:

```bash
kubectl -n mcp-tunnel exec <pod> -c tunnel-client -- \
  /tunnel-client doctor --config /etc/tunnel-client/config/tunnel-client-config.yaml
```

With three pods, that means three runs. An install with another install name uses it in place of `mcp-tunnel`. Keep the direct route to Anthropic open until the check passes on each pod.